`permissionMode` sets the permission mode of a Claude Code subagent from its frontmatter. The field is optional and accepts `default`, `acceptEdits`, `auto`, `dontAsk`, `bypassPermissions`, `plan`, or `manual`, where `manual` is an alias for `default`. It has no effect on plugin subagents, the subagents that come from installed plugins, because Claude Code ignores the field for them.

```yaml
---
name: code-reviewer
description: Reviews code for quality and best practices
permissionMode: plan
---
```